A platform engineer supports a Linux team where some people install Claude Code from npm and others use the native build. He expects commands inside the sandbox to be kept away from local unix sockets, and he needs to know from which release both install types deliver that.

The release he is looking for is Claude Code 2.1.92, from April 4, 2026. Starting there, the Linux sandbox shipped its `apply-seccomp` helper in the npm build and in the native build alike. Including the helper restored unix-socket blocking for sandboxed commands.

His practical step is to have each teammate run `claude --version` and update if the number is below 2.1.92. The change concerned the Linux sandbox and commands that run sandboxed.